**A developer policy that changed the browser for marketers**

Aiko, an Owner of a Claude for Teams organization at a publishing house, tightened browser rules with her engineers in mind. Soon a marketing colleague reports that the browser inside the Claude desktop app is more restricted during chat.

The two events are connected. Aiko set `disableBrowserExternalNavigation` in Claude Code server-managed settings, under **Organization settings > Claude Code > Managed settings** on claude.ai. The Claude desktop app reads two keys from those settings itself: `browserExternalPageTools` and `disableBrowserExternalNavigation`. Setting either one also restricts the desktop app's built-in browser in Cowork and in chat.

Before saving either key, Aiko should consider everyone who uses the built-in browser in Cowork or chat, including people who never write code, and warn them about the change.